`footerLinksRegexes` is a Claude Code setting that adds clickable link badges to the footer when an ID appears in the conversation. It needs no script. That makes it different from a custom status line, the bar at the bottom of Claude Code that runs a shell script you configure. When linked badges for IDs are all you want, configure `footerLinksRegexes` instead of building a status line.